A consultancy ships the same inventory-forecasting agent to clients who each insist on their own cloud. The lead developer wants to know where Claude Fable 5.2 can run and which model name to configure.

One ID, `claude-fable-5-2`, covers most of the list:

- the Claude API, open to all customers
- Claude Platform on AWS
- Claude Models on Google Cloud (Anthropic managed)
- Claude Models on Google Cloud (Google managed)
- Claude in Microsoft Foundry, on Anthropic infrastructure

Claude Fable 5.2 is offered on Amazon Bedrock as well, but that platform takes an inference profile ID such as `global.anthropic.claude-fable-5-2`. The configuration file can therefore default to `claude-fable-5-2` and override it for Bedrock clients. Claude Platform on AWS and Amazon Bedrock are separate entries, so an AWS client must say which one it uses.